**Version requirement for `--environment` and `--ref`**

`--environment` and `--ref` are Claude Code dispatch flags: the first creates a session on a given environment, and the second bases the session's checkout on a named ref. Both need Claude Code v2.1.224 or later on the machine that runs the test script. The self-hosted runner has that same minimum version. Self-hosted environments, which such a script tests, are in public beta on Team and Enterprise plans.